**Small controls inside the editor**

A freelance developer works with Claude Code in VS Code using an API key. He wants to see what a session has cost, stop a forgotten background shell, copy an answer for a client, and log out afterwards.

Claude Code 2.1.277 added each of these to the VS Code extension. Session cost and token usage appear in the Account & usage dialog and the session manager where plan limits do not apply: Vertex, Bedrock, Foundry and API key. His API key qualifies.

Typing `/tasks` opens the agent map, which lists background shells and other running tasks, each with a Stop. Responses have a Copy response button, and `/copy` can be typed. The panel menu has a Sign out row, with `/logout` as the typed command. The Archived sessions group also gained an "Unarchive all" action.